**Australian routing for Claude on Bedrock from a `us-west-2` client**

*My client is configured for `us-west-2`. I figured I could change `global.` to `au.` in the model ID and leave the rest alone. Right?*

That is half of the change. To use a regional endpoint (CRIS) on Amazon Bedrock's `bedrock-runtime`, you replace `global.` with a regional prefix, and you also send the request to an AWS region that the prefix covers. For `au.`, named for Australia, `ap-southeast-2` is such a region. Your `us-west-2` client pairs with `us.`, as in `us.anthropic.claude-opus-4-6-v1`.

Check too that the Claude model you call takes `au.`, because the available prefixes depend on the model. Regional endpoints carry a 10 percent premium over global ones on Claude 4.5 and later models outside AWS GovCloud.